`Pathname("/path/to/file")`, passed as the `file:` argument of `anthropic.files.upload`, does two jobs in the Anthropic Ruby SDK: it sends the file name, and it avoids paging a large file into memory. Load the class with `require "pathname"` first. The call returns metadata whose `id` identifies the uploaded file.

```ruby
require "pathname"

anthropic = Anthropic::Client.new
file_metadata = anthropic.files.upload(file: Pathname("/path/to/file"))
puts(file_metadata.id)
```